Vetting an Agent Skill before an enterprise rollout starts with reading every file in its directory and running its scripts in a sandbox. The reviewer then looks for adversarial instructions, for network calls or external URL fetches, and for credentials hardcoded in the files. Next come a list of the tools and commands Claude is told to run, confirmation that referenced URLs lead to expected domains, and a last search for data exfiltration patterns. Together these eight steps form the review checklist, which applies to third-party and internally written Skills alike.